`eval_retrieval.py` and `eval_end_to_end.py` hold the test logic for the Promptfoo evaluation in the Retrieval Augmented Generation (RAG) cookbook of Anthropic's claude-cookbooks repository. The test logic for the retrieval system is in `eval_retrieval.py`, while the test logic for the end-to-end system is in `eval_end_to_end.py`. Promptfoo itself also has a wide array of built-in tests.